Gap-surfacer, the skill in Anthropic's regulatory-legal plugin that tracks gaps between regulations and company policies, does not close gaps on its own. Closing has two requirements: a resolution note and the human action that the note describes. For a note such as `Resolution: "Policy updated v2.3, approved [date]"`, the policy update and approval are that human action. The plugin is published in the claude-for-legal GitHub repository.